When a Zoom REST API integration needs to step through results that span several pages, it has two options, and one is on its way out. The Zoom plugin's `build-zoom-rest-api-app` skill, part of `anthropics/knowledge-work-plugins`, describes `page_number` as a legacy method that is being phased out and tells developers not to use it. The approach that the skill recommends in its place is `next_page_token`.